# Nansen: Onchain Analytics Inside Claude

Nansen is a plugin listed in the Claude marketplace at claude.com/marketplace/plugins/nansen. Its listing describes it as "Crypto and blockchain analytics for tokens, wallets and Smart Money across Ethereum, Solana, Base, Hyperliquid and more." Smart Money is one of the groups of market participants whose activity Nansen reports on, alongside whales, exchanges and fresh wallets.

The plugin works through questions put to Claude. A user asks about a token, about a wallet or about what Smart Money is doing, and Claude replies with live Nansen onchain data, meaning data about activity recorded on a blockchain. According to the listing, that data spans major chains, including Ethereum, Solana, Base, Arbitrum, BNB Chain, Hyperliquid and Bitcoin.

Two of the plugin's capabilities concern a single token, and they answer different questions.

The first describes the token itself. For any token, the plugin can retrieve price, market cap, supply, holders, volume and liquidity. It can also return two kinds of quantitative scores that come from Nansen, one for momentum and one for risk.

The second describes movement. Following a token's flows shows who bought or sold it recently, and how four groups are moving it: Smart Money, whales, exchanges and fresh wallets.

A user studying a token on Base could therefore ask first for its liquidity and Nansen risk score, then ask who has been selling it recently and how exchanges are moving it. The first question uses the lookup capability and the second uses flow tracking.